**Three levers for an agent that keeps running out of room**

On the Claude API, a conversation that mixes thinking with tools can fail without a visible answer. If the context window limit (1M or 200k tokens, depending on the model) is reached while Claude is reasoning, the output stops partway through the thinking block and the turn contains no text response. Three features address different parts of that risk.

| What you observe | Feature | Effect |
|---|---|---|
| Many or long tool definitions | Tool search tool | Defers tool definitions |
| Old reasoning lingers in history | Thinking block clearing | Removes earlier thinking blocks |
| The model has no stated limit to work to | Task budgets (beta) | Gives the model an explicit budget |

**Tool search tool.** Tool definitions are part of the request and use up the window like any other input. Deferring them leaves more space for the conversation.

**Thinking block clearing.** Some models keep previous thinking blocks by default, among them Claude Opus 4.5 and later Opus models, Claude Sonnet 4.6 and later Sonnet models, and Claude Haiku 5.5. On these, reasoning from a completed tool use cycle remains in context after the next `user` turn starts, until you clear it. The block that accompanies a tool request must still be returned with that request's tool results.

**Task budgets.** The API injects context awareness tags, which report remaining window space, only for Claude Sonnet 4.5 and Claude Haiku 4.5. To hand another model an explicit budget, use task budgets. They are a beta feature and require a model that supports them.